**What an MCP Server Evaluation Measures**

Anthropic's anthropics/skills GitHub repository includes a skill called mcp-builder, and among its reference files is the MCP Server Evaluation Guide, found at `skills/mcp-builder/reference/evaluation.md`. An MCP server provides tools that a large language model (LLM) can call. The guide explains how to create evaluations that test whether LLMs can effectively use such a server to answer realistic, complex questions using only the tools provided.

The guide takes a definite position on what makes a server good. In its view, quality is not a matter of how well or how comprehensively the server implements tools. What counts is how well those implementations, meaning their input/output schemas, their docstrings or descriptions, and their functionality, enable an LLM to answer realistic and difficult questions when it has no other context and can reach only the MCP server.

To test this, the guide calls for 10 human-readable questions. Answering them must need only read-only, independent, non-destructive and idempotent operations. Every question should be realistic, clear and concise, unambiguous, and complex enough to require potentially dozens of tool calls or steps. It should also be answerable with a single verifiable value that the author identifies in advance.

Realism and length both have a place in the design. The questions should mostly reflect real human use cases, namely the information retrieval tasks that humans assisted by an LLM would care about. They may also require dozens of tool calls, and the guide gives two reasons for allowing that: long sequences challenge LLMs with limited context, and they encourage MCP server tools to reduce the information they return.